A dog-training app written in Java shows owners a long personalized plan as Claude streams it. Planning for responses that pause and continue, the developer has sketched two chores: attaching a beta header to each call, and a filter that hides text the owner has already seen.

Automatic resuming in the Anthropic Java SDK covers both. Resumable Messages is the Claude API beta that continues a paused assistant turn in a later request, using a resumption token. With `BetaAutoResumeInterceptor` passed at client creation, along with a limit on each turn's resuming requests, the SDK handles requests made through `client.beta().messages()`: it enables Resumable Messages and sends the `resumption-2026-10-08` beta header itself. The SDK's stream also does not repeat output from before a pause, so the filter can go. Each underlying request is billed, and the plan can still end unfinished if the limit is reached or no token arrives.